**What limits does the desk_agent Acme manual put on custom add-ons, late extra charges from the shop, and sublet lines?**

Step 9.4 of the fictional Acme Insurance manual in Anthropic's desk_agent eval treats each differently. Aftermarket (custom) equipment lines are paid up to $1,000 in total across all such lines, unless a custom equipment schedule is in effect, in which case they are paid in full (EXCL-10). Supplement lines sent after the work was already finished, with no supervisor approval on file, are re-priced like other catalogue lines and then paid up to $500 in total. Supplements requested before the work and approved count as ordinary lines. Sublet lines with an invoice on file are paid as billed.